**Who creates the signing secret for MCP webhooks**

An application that subscribes to MCP webhooks is not expected to make up its own signing key. The Model Context Protocol Events extension (SEP-3415, Final, created 2026-10-05) recommends, at SHOULD level, that the client SDK produce the value on the application's behalf and avoid offering an API that invites developers to choose one by hand. The generated value is sent in the `delivery.secret` field of `events/subscribe`.